A Claude user who has a quick legal question, a complex situation, or a document that needs a closer look can reach an attorney from inside Claude. The plugin that makes this connection is Rocket Lawyer, which links the user with Rocket Lawyer's network of attorneys. It appears in the Claude marketplace at claude.com/marketplace/plugins/rocketlawyer, under the description "Attorney access for contract reviews & legal protection".